A freelance developer named Tomás is asked by a client to give a support chat two palettes, one for daytime viewing and one for a darker screen, both in the client's brand colors. He is working from the Claude Customer Support Agent quickstart in the anthropics/claude-quickstarts repository.

Theme colors and styles in this quickstart are defined in `styles/themes.js`. The file exports a `themes` object, and each theme in it, such as `neutral`, holds a `light` color set and a `dark` color set:

```javascript
// styles/themes.js
export const themes = {
  neutral: {
    light: {
      // Light mode colors for neutral theme
    },
    dark: {
      // Dark mode colors for neutral theme
    }
  },
  // Add more themes here
};
```

Tomás can either change the color values inside `neutral` or add a new theme alongside it with its own `light` and `dark` entries. Both changes are made by adjusting the color values in this one file.